A business owner who hands prospecting to Claude keeps control of two things: what goes out to prospects and what lands in the customer relationship management (CRM) system. Messages stay in draft form unless the owner gives explicit approval for the batch. Any write to the CRM waits for a yes, and Claude is not to open a new deal unless prompted. These rules are among the approval gates that "must hold" in grow-pipeline, a skill in Anthropic's small-business plugin (repository anthropics/knowledge-work-plugins on GitHub).